**Continuing a message thread on the Claude API started returning `404` after we changed how we set customer IDs. Is that related?**

It is if a `passthrough` user profile ID is on either side of the change. A user profile ID is the `uprof_` value that attributes a request to one end customer, and a `passthrough` one belongs to a profile created with `access_type` set to `passthrough`. When a conversation that uses a message thread switches between such an ID and any other ID, or no ID, the request to continue the thread returns a `404` error.

If you use the SDK thread helper, it then replays the conversation in a new thread. To avoid the error, keep the same `passthrough` ID on every request in the conversation.